**Deciding whether a question belongs to Anry**

The Anry plugin, published in the Claude marketplace by Flowganise Pty Ltd, ships with two parts: a connector named Anry that connects to mcp.anry.io, and a component called anry-bootstrap. The description of anry-bootstrap works as a checklist for the kinds of questions the plugin is meant to take.

Questions about how a site performs fit it. That group covers revenue, conversions, paid ads performance and the site's setup. An owner asking why conversions fell, or how a paid campaign is doing, is asking something within this scope.

Questions about what visitors did also fit. Here it matters how the data is gathered. Anry reads sessions that a tag records on the user's own site; the user installs that tag and discloses it to visitors. Per the listing, whatever is entered into forms is masked inside the browser, and browsers that send Global Privacy Control are not recorded.

Questions about being found fit too. The component covers how a site is found on Google, and it covers what four named assistants answer: ChatGPT, Perplexity, Google AI Mode and Claude. The plugin's listing describes this side of Anry as dealing with what AI assistants say about a business and how it turns up on Google, working with the playbooks from which Anry's own analysts reason.